PanOS MCP is a plugin listed in the Claude marketplace on claude.com. Its listing describes it as a way to control Palo Alto Networks PA-Series firewalls and Panorama with AI. The marketplace page carries an "Add to Claude" link and names individual tools that the plugin exposes, such as `get_firewall_info` and `get_security_rules`.